The draft-content skill in Anthropic's marketing plugin, kept in the anthropics/knowledge-work-plugins repository, gives case studies a seven-part structure. A title emphasizes the result, and a customer overview gives industry, size and challenge. A challenge section follows, then a solution section describing what was implemented. The results section contains metrics, and Claude is told to prompt the user for that data. A customer quote placeholder and a call to action finish the list.